Two similarly named APIs on Claude Platform cover an organization's usage and cost data. The Usage and Cost Analytics API, which is in beta, is the one to use for tracking usage and costs. The Usage and Cost API, without "Analytics" in its name, is the legacy API for this data. A Claude Enterprise (claude.ai) organization needs a key with the `read:analytics` scope to call the Usage and Cost Analytics API.